**After leaving a session's page in the self-hosted Claude Managed Agents console, how do I get back to it, or to one that our app kicked off?**

Select **Sessions** in the sidebar, then select the session you want. That list isn't restricted to sessions begun in the browser; one that an application started through the API opens the same way.

Your role limits what appears. Administrators see every session on the server, whereas people with the `developer` or `user` role see only sessions created under their own sign-in. If your app used the server API key, its sessions are visible to administrators alone.